**What can Claude look at through the Spark plugin?**

For reading and searching, the Spark plugin lets Claude browse and search emails and list folders. Claude can read full threads, including message bodies and attachments, rather than only subject lines. It can also look up contacts and review meeting transcripts. A request such as "find the thread about the quarterly offsite and summarize the attached agenda" draws on this part of the plugin: a search, then a full thread read with its attachment.